**I need to open a ticket with Anthropic about an MCP managed auth problem. Is there a reference I should include?**

Quote the `correlation_id` if the event has one. It is an opaque identifier that customers can give when contacting Anthropic support, and it appears as an optional field on two Compliance API activities for enterprise managed authorization (auto-connect). On `mcp_server_managed_auth_issuer_registered` it refers to an administrator's request that an authorization server trust an identity issuer. On `mcp_server_managed_auth_token_exchanged` it refers to a user's attempt to obtain an access token for an MCP server. Retrieve the event with `GET /v1/compliance/activities` and copy the value exactly. Since the field is optional and nullable, some events may not carry it.